Teachers using a gradebook app can ask for class averages or score distributions, and the model answers by running code to do the arithmetic. The feature was written for Claude Haiku 3.5. Its developer now wants Claude Haiku 5.5 behind it and finds `code_execution_20250522` in the request's tool list.

That identifier is a version of the code execution tool, and it is the Python-only one. Claude Haiku 5.5 accepts `code_execution_20250825` and later versions, so an integration on `code_execution_20250522` has to move to one of those.

The developer updates two values in the Messages API request together: the model becomes `claude-haiku-5-5`, and the code execution tool version becomes `code_execution_20250825` or a later one. The other migration changes still apply, including all those required when coming from Claude Haiku 4.5.